Before a portfolio meeting, a drug discovery scientist must judge whether a particular protein is worth pursuing and which disease it might be pursued for. The evidence is scattered across several public websites and her own team's project folders.

Claude Science, from Anthropic, lists this job as target and indication assessment, where the target is the molecule a drug would act on and the indication is the condition to be treated. According to Anthropic's product guide, the assessment draws on four public resources, PubMed, ChEMBL, ClinicalTrials.gov and Open Targets, together with internal program files. Her team's folders are therefore an input alongside the public record. The guide places this use case in "Discover and plan," the early stage of reading, reconciling and designing that it says Claude Science compresses.